**Q: Where was the fine print for the Claude 4 Invite Contest? I'm after the full terms, not a summary.**

The complete details were in a document titled the Claude 4 Invite Sweepstakes Official Rules. Its name uses "Sweepstakes" rather than "Contest," which is worth knowing when looking for it. It covered the eligibility requirements and the rules of play for the referral drawing, whose prize was four months of the Max plan for the Claude apps.

In brief, the contest was for existing Free, Pro and Max plan users aged 18 or older in eligible countries or regions, with one entry for each new user who signed up through a referral link and sent a message. The Official Rules held the full version.